Picking which tunnel to use and deciding when its token changes are both handled in one place for a programmatic-access Helm install of Claude Platform MCP tunnels (research preview). To reuse a tunnel from the Claude Console, supply its ID; to let the setup hook make a new one at install time, leave the string empty. To get the token rotated at the next upgrade, increment the version. These are `id` and `tokenVersion` under `tunnel` in `values.yaml`:

```yaml
tunnel:
  id: "tnl_..."
  tokenVersion: "1"
```